A manufacturer gave each plant its own MCP tunnel in Claude Enterprise so that Claude could query local maintenance systems. For the eleventh plant, the Owner is stopped in claude.ai by **This organization already has the maximum number of tunnels it may create**.

An organization has a limit of 10 tunnels. There are two ways forward: remove a tunnel that isn't used, or ask the Anthropic account team about the limit.

Removal needs care, because removing a tunnel archives it and archiving can't be undone. The Owner should pick the tunnel together with the person who runs its tunnel stack, the software deployed for it on Helm or Docker Compose. If someone later runs the setup component against the archived tunnel, setup fails with a 400 status, and the remedy is to set up a new tunnel.